Nobody at a small subtitle-translation studio can say whether its work is easy or hard for current Claude models, and the budget allows only a few eval runs before a migration on the Claude API. An eval-driven cost search answers that question with its first run. Lay out a grid of model tiers against effort levels, fix a quality floor (the minimum acceptable score) beforehand, and run the entry cell: the highest cost-plausible new-generation tier at low effort.

That one bounded probe identifies the regime. On a measured ordinary-workload eval the entry cell passed at low effort, and on a measured frontier-hard eval it failed the floor. The regime decides whether upgrading the model acts as a cost lever or a quality lever. After a pass the search steps down a tier, and after a fail it steps to higher effort. A result inside run-to-run noise gets repeated first.